When a contract fixes which model a Claude application uses, or a particular person owns one of its prompts, a search for lower latency works around those parts. They stay unedited, and the user is told about that assumption with the first proposed change. A question is raised only if the code makes the assumption doubtful. The `/claude-api latency-optimize` workflow applies this default to anything that looks owned or pinned.